After a reorganization, Marcus, a legal operations specialist, finds that one part of his team's setup is out of date while the rest still holds. He would rather not repeat every onboarding question to fix it. The setup is the practice profile of the Product Counsel Plugin (product-legal) in Anthropic's claude-for-legal repository, a plain-text file of the team's review framework, risk calibration and escalation rules.

The closing note of the plugin's cold-start-interview skill gives him two routes. He can re-interview just one part of the profile, putting that part in place of `<section>`:

```
/cold-start-interview --redo <section>
```

He can also edit the config file directly. It is stored here:

```
~/.claude/plugins/config/claude-for-legal/product-legal/CLAUDE.md
```

Either route lets Marcus correct the stale part without going through the full re-interview.